**Repeating work without asking each time**

A fresh summary of your team's Slack channels each weekday morning takes one request once Slack is connected: tell Claude to summarize new messages every weekday at 8 AM, and it writes a new summary on each run. Your computer can be switched off, because this kind of work can run in the cloud. Claude calls these scheduled tasks. You set them up by asking in unified Claude, the combined chat and Cowork experience for Pro, Max, and Ultra plans and for Team and Enterprise plans with **Chat and Cowork unified** on.